**Q: What eats time in a Claude API task besides the model generating?**

Several things add to wall-clock time outside the model:

- tool execution
- the network
- queues
- a compaction
- a retry after hitting a rate limit
- your application's own processing

Together these make up the "everything else" term in the approximate equation task time = calls × time to first token + output tokens ÷ output speed + everything else. Cutting that term is one of the five ways to shorten a task, alongside fewer calls, a shorter time to first token, fewer output tokens and faster output. If a slow tool dominates your agent's runs, for example, the seconds to recover sit in this term. Measure the whole task to confirm any gain.